A team lead named Chloé feeds the status of Claude Code background sessions into a wall display. One morning a session showed as busy for an hour when it was really waiting for someone to answer a prompt, and she started opening each session by hand to check.

Claude Code 2.1.212 (July 17, 2026) corrected the label. In the agent view and in `claude agents --json`, sessions waiting on a sandbox, MCP-input, or managed-settings prompt were changed to show as "Needs input" instead of "Working". Her display can read from:

```
claude agents --json
```

On 2.1.212 or later, Chloé can highlight sessions marked "Needs input" and attend to those, since a session held up by any of those three kinds of prompt carries that status.